`load_test_mode` changes how a Claude apps gateway treats its concurrent upstream request limit, the cap (256 per replica by default) on requests sent upstream at the same time. In a load test with `load_test_mode`, requests don't wait at this limit. A replica still logs the warning containing `client requests are open`, which it writes while it has more requests open than the limit, at most once a minute.